**Q: My helper around `client.messages.stream()` in TypeScript has grown ugly. It builds a promise, resolves it from one `.on()` listener, rejects from another, and I still haven't covered cancellation. Is there a cleaner design?**

Delete the wrapper. In the Anthropic TypeScript SDK for the Claude API, the stream object has `finalMessage()`, which covers the completion, error and abort states internally. Putting `.on()` events inside `new Promise()` duplicates that work, and you should avoid it.

```typescript
const stream = client.messages.stream({
  model: "claude-opus-5-6",
  max_tokens: 64000,
  messages: [{ role: "user", content: "Hello" }],
});

const message = await stream.finalMessage();
console.log(message.usage.output_tokens);
```

The value you get back is the complete `Anthropic.Message` object, so streaming doesn't cost you access to the whole message.